**At Airtree, wasn't Claude Cowork basically a personal productivity tool, with each person building their own automations for themselves?**

That isn't how Airtree Partner Jackie Vullinghs described it. In a Q&A with Anthropic, Vullinghs said the venture capital firm saw that using Claude Cowork across teams multiplied its value. The reason was sharing: Skills, which the firm's staff create to automate routine tasks, could be built by one person and then used by everyone. As a result, Vullinghs said, "Cowork became shared firm infrastructure rather than just an individual productivity tool." Individual employees had started earlier with Claude Code, and this sharing of Skills is what Airtree observed once Cowork was in use across its teams.